# Case study: a settings dashboard that grew

An engineer in a Claude Enterprise organization built an internal dashboard on the Claude Compliance API, and its scope needs changed over two versions.

**Version 1.** The dashboard displayed the effective settings in force for organizations under the parent organization. A second tab showed an organization's Security posture: the current results of most security controls, along with the attestations that the response shows. A Compliance Access Key with `read:compliance_org_data` served both tabs, and it also supplied organization names, types, roles, and groups.

**Version 2.** Colleagues asked for three additions: a list of the organization's users, the members of each group, and an indication of who made each attestation. The existing key could deliver none of them.

| Addition | Scope needed |
| --- | --- |
| User listing | `read:compliance_user_data` |
| Group membership | `read:compliance_user_data` |
| User ID of the person who attested, where the endpoint returns it | `read:compliance_user_data` and `read:compliance_org_data` together |

The engineer looked for a way to add the scope and found none, because the scopes of a Compliance Access Key are immutable once it exists. A new key was created with both read scopes, the dashboard switched to it, and the first key was deleted.

A Console Admin API key offered no shortcut. It keeps the Compliance API scopes that it received at creation, and user and group listings are outside what it can reach.

Before approving version 2, the team noted its cost: the added scope also reads chats, files, projects, and session transcripts in the organizations that the key covers, although the dashboard displays none of them.